**Who makes the Website SEO Audit plugin for Claude, and where would I find it?**

Pagespool makes it. Website SEO Audit is a plugin listed in the Claude marketplace, and its page is at claude.com/marketplace/plugins/website-seo-audit. The listing files it under two categories, Marketing and Websites. SEO stands for search engine optimization, the work of getting a site to show up well in search results. The listing page carries an "Add to Claude" link, which opens in a new tab, and it names Pagespool in the "Made by" line.